Which ID comes first when managing Claude Platform workspace members in the Anthropic Python SDK depends on the operation. Changing or ending an existing membership leads with the user's ID and names the workspace by keyword:

```python
import anthropic

client = anthropic.Anthropic()

client.organization.workspaces.members.update(
    "user_01WxYzAbCdEfGhJkMnPqRsTu",
    workspace_id="wrkspc_01JwQvzr7rXLA5AGx3HKfFUJ",
    workspace_role="workspace_admin",
)
```

That order applies to `members.update` and `members.remove`. Bringing someone in reverses it, so `members.add` starts with the `wrkspc_` ID and takes `user_id=` as a keyword. These are Admin API endpoints, which a key scoped to a single workspace can't call.